A meditation app's guide has one function, which pulls a user's session history. Most conversations are quiet, reflective exchanges, and the developer wants the lookup to stay an occasional event. She is drafting the system prompt and wants wording that won't encourage extra calls.

The Claude API's default `tool_choice`, `{"type": "auto"}`, has Claude determine on each turn whether to call a tool or respond directly, and the system prompt steers where that boundary falls. An instruction like this one keeps triggering conservative:

```text
Use your judgment about whether to call a tool or respond directly.
```

The history function remains available for a request such as "How often did I practice last month?" Lines like `"Use the tools to investigate before responding."` or `"Always call a tool first before responding."` work in the opposite direction and increase tool use, so they don't belong in this app's prompt.